# Decision guide: composition or inheritance for Java schema classes in Claude structured outputs

When several response types share fields, the Claude Java SDK lets you reuse structure in two ways as it derives a structured outputs JSON schema from your classes. Choose by the JSON shape you want.

**Choose composition for nested JSON.** A class that holds other classes as fields yields one sub-object per field.

```java
static class A { public String a; }
static class B { public String b; }

static class Composed {
    public A composedA;
    public B composedB;
}
```

```json
{
  "composedA": { "a": "hello" },
  "composedB": { "b": "world" }
}
```

**Choose inheritance for flat JSON.** A subclass's own fields sit beside the inherited ones at a single level.

```java
static class Base { public String a; }

static class Derived extends Base {
    public String b;
}
```

```json
{
  "a": "hello",
  "b": "world"
}
```

| You want | Pattern |
| --- | --- |
| Related values grouped under their own key | Composition |
| Shared and specific values in one object | Inheritance |

Neither pattern makes a shared part optional. Schemas derived from classes list every property as required, so `Composed` requires both `composedA` and `composedB`, and `Derived` requires both `a` and `b`. Writing `@JsonProperty(required = false)` changes nothing, because the Java SDK disregards the `false`.

All fields in these examples are `public` on purpose. Unless Jackson annotations say otherwise, only `public` fields and `public` getters reach the schema.